An independent developer has finished a weather server for the Model Context Protocol (MCP) and has a question about the descriptive data that accompanies servers in the project's official catalog. She guesses at a Discord channel name ending in "-wg", as many groups use, and her guess is wrong.

The people she wants are the MCP Registry working group, which builds and maintains the official MCP Registry and its server metadata ecosystem. Radoslav Dimitrov leads it. Its Discord channel doesn't follow the pattern she guessed: it is `#registry-dev`. Server metadata is part of the group's stated focus, so her question belongs there. The Registry working group, like the other MCP working groups, operates under a charter and delivers concrete outcomes such as SEPs, extensions, and code.